The transcript in the Console session viewer for Claude Managed Agents (Developers and Admins only) is grouped by model request, showing thinking, tool calls with their inputs and results, and streaming text. Its **Filter events** box matches on ID, type, tool name or text, and pressing Enter steps between matches. You can copy the transcript or download it as JSON; when a filter is active, the export is filtered too.